**Surely latency work is pure data analysis? I figured I could diagnose our Claude API service from exported logs without opening the repo.**

Logs give you real numbers, but they leave gaps. Certain structural facts that shape latency appear in no log, and the code is the only source for them. Open the request-building code and the agent loop (the code that calls the model repeatedly until a task is done) and check what each call sends and whether that content is cached.

Prompt order is one example. With prompt caching, static content belongs first, and anything dynamic placed above the cache breakpoint reads cold. You see that arrangement in the code that assembles the prompt. Like reading logs, reading code is unbilled, so do both before paying for a timed baseline run.